A spreadsheet cleanup service built on Claude Managed Agents (beta on the Claude API and Claude Platform on AWS) marks a job "done" whenever the session goes quiet. Some jobs marked done were in fact declined.

A refused turn in Managed Agents ends with a `session.status_idle` event in the session's stream, and the session goes idle. Idleness alone therefore doesn't show that the work succeeded. The service needs to inspect two fields on that event and treat the turn as refused if either one is `"refusal"`:

- `stop_details.type`
- `stop_reason.type`

Neither field is enough alone. On a refused turn, `stop_reason.type` can be `"end_turn"`, so checking only that field misses some refusals. `stop_details` is `null` on any other turn and can also be `null` on a refused turn, so the code must handle that before it reads `type`.